# Questions and Answers: Secrets and Tokens in a macOS Zoom Meeting SDK App

These answers follow the macOS Meeting SDK environment variables reference in the Zoom plugin, the Claude plugin for Zoom integrations published in Anthropic's knowledge-work-plugins repository.

**Where should signing take place?**
On the backend. The reference gives this advice in its notes, and its table describes `ZOOM_SDK_SECRET` as the "Server-side signing secret".

**Which credentials does an app always need, and where are they?**
It needs `ZOOM_SDK_SECRET` together with `ZOOM_SDK_KEY`, the SDK signing identity. Each is marked required, and each appears under Zoom Marketplace -> Meeting SDK app -> App Credentials.

**What is `ZOOM_ZAK`?**
That variable holds the host authorization token.

**Does every session call for it?**
The reference ties `ZOOM_ZAK` to one case only, a host starting a meeting. Its "Required" column shows "Host start" for this variable, in contrast to the plain "Yes" given to the key and the secret.

**Can the host token be copied from App Credentials like the key and the secret?**
The reference names a different origin. A developer obtains the `ZOOM_ZAK` value through the Zoom REST API token flow.

**What changes when the app is distributed as a desktop application?**
For desktop distribution, the Zoom plugin's reference advises that runtime token handling be kept outside checked-in configs, meaning configuration files committed with the project's code. This advice sits beside the backend-signing note, and the two are the only notes that the reference adds to its table of variables.